Reconciling October, an accountant at an energy utility tells the developer that the department totals in the internal billing tool don't equal the Claude Enterprise invoice, and asks whether the tool picked the wrong one of two cost figures.

Each Usage and Cost Analytics API cost row has both figures, as decimal strings in cents. `amount` is the cost after discounts and before any credits. It is the one to use for charging departments, and it might not match the invoice. `list_amount` is the cost at list prices. A tool that bills from `amount` has chosen correctly even when the invoice differs.

The plan type matters too. On a seat-based Enterprise plan, neither `amount` nor `list_amount` includes usage that seats cover. These rows come from the report by claude.ai project and project tag, which is in beta (header `analytics-usage-cost-2026-08-24`).